A yoga studio manager clicks "Class Schedule" in her site's top menu and gets a page-not-found error. She is about to have the site reviewed and wonders whether missing things will simply be skipped over.

Under the audit checklist in the seo-ai-visibility skill, from Anthropic's Small Business plugin, they get reported. The checklist tells Claude to name anything unreachable during the crawl. It also says that a 404, the error a site returns for a page it cannot find, is itself a finding when the page is linked from the main menu. Her broken schedule link would count.

An absent file can be a finding too. The checklist has Claude fetch `/llms.txt` along with the site's pages, and its note on that file reads "Usually absent — that is a finding." If the studio's site has none, the audit records that.